"Your own server certificate" is the only certificate option for a Claude Enterprise MCP tunnel that keeps the certificate authority (CA) key out of the deployment. Under it, the key lives in your own certificate system. The two alternatives, the setup token and "your own CA", both place the CA key inside the deployment, so creating the CA yourself is not enough to keep the key out.